**Picking a model for a new agent. Can I dodge the thinking-signature check by going with Haiku?**

Not with Claude Haiku 5.5. Preserved thinking, the check that ties each `thinking` block to the conversation that produced it, applies to these models today:

- Claude Fable 5.2 and Claude Fable 5.1
- Claude Mythos 5.2 and Claude Mythos 5.1
- Opus 5.5+
- Sonnet 5.5+
- Claude Haiku 5.5

The Prefix checks page lists the models and advises keeping conversations append-only, meaning new content goes at the end and nothing already sent is changed. For a new agent on the Claude API, designing it that way from the start means the check goes unnoticed on any of these models.